**UTF-16 files in Claude Code artifact publishing**

UTF-16 is the one alternative to UTF-8 that Claude Code uses to decode the file behind an artifact. It applies only when the file opens with a little-endian UTF-16 byte-order mark, and any other file is decoded as UTF-8. If a file with that mark fails to decode, the refusal message names `UTF-16`, though its instruction remains to rewrite the file as UTF-8.